**Q: Since Claude cites its sources when it searches the web, I can treat the answer as already fact-checked, right?**

No. Citations make verification easy, but checking important information is still your job. Claude strives for accuracy when it uses web search in the Claude apps, and two habits are recommended on top of that. First, cross-reference the sources that Claude cites so you understand the full picture. Second, when a decision is critical, base it on authoritative sources. Every web search response includes citations and source links, so you can open the original pages and compare what they say with Claude's summary before you act on it.